**The `Implementation` interface in MCP schema 2026-07-28**

`Implementation` is the interface that describes an MCP implementation in the Model Context Protocol (MCP) schema, version 2026-07-28. Two string fields are required: `name` and `version`, the latter being the version of this implementation. The fields `icons`, `title`, `description` and `websiteUrl` are optional, and `websiteUrl` holds the URL of the implementation's website.

```ts
interface Implementation {
  icons?: Icon[];
  name: string;
  title?: string;
  version: string;
  description?: string;
  websiteUrl?: string;
}
```